**I'm brand new and haven't set up any business details yet. Claude will stop and check with me before it opens a connected Drive in the Small Business plugin, right?**

Yes, that is what the plugin's instructions call for. The tenant-scope rules in Anthropic's Small Business plugin cover two cases: there is no business context yet (the `## Business context` block with your business name and website domain), or the connected document-store account does not match it. In either case Claude is told to stop and ask in one line, such as "The Drive connected here looks like <account>; is that yours, or should I use an upload?" It is also told to read nothing from the store until you answer.